In a home-made secrets table, a developer labelled each row with a nickname such as "notion-main". Moving her genealogy-research agent to Claude Managed Agents, she looks for the field that ties a stored secret to its use, and finds that it differs by kind of secret.

Credentials are added to a vault, the Managed Agents credential store, with the SDK call `client.beta.vaults.credentials.create(...)`. There are two categories with two keys.

MCP credentials (`mcp_oauth` or `static_bearer`) are keyed by the MCP server's URL. When the agent connects to that URL, the token is injected, and if nothing matches, the connection is attempted unauthenticated.

```json
"mcp_server_url": "https://mcp.notion.com/mcp"
```

Environment-variable credentials (`environment_variable`) are keyed by `secret_name`, which is the variable's name.

```json
"secret_name": "NOTION_API_KEY"
```

Her nicknames can go in `display_name`, which is not the key in either category.